**Q: As I understand it, the regulatory-legal plugin in Claude for Legal only looks at regulatory feeds on a schedule, so I have to wait for the next run. Is that right?**

A: No, there is an on-demand option too. The regulatory-legal plugin in Anthropic's Claude for Legal repository watches feeds in two ways. Typing `/regulatory-legal:reg-feed-watcher` checks the regulatory feeds right now and reports what is new. Separately, an agent named reg-change-monitor runs on a schedule, sweeping the regulatory feeds and applying a materiality filter to what it finds. The agent is listed as scheduled and has no slash command of its own, so the command is the one to use when you want an immediate check.